An IT administrator fields a ticket: a developer can't get Claude Code's Remote Control working and only knows that "it doesn't connect." Earlier tickets like this took several rounds of guessing.

Claude Code 2.1.178 (June 15, 2026) improved Remote Control error messages in two ways that help here. A connection failure began showing a persistent red "/rc failed" indicator in the footer, so the developer can see the failed state without catching a passing message. The "not yet enabled" error also started explaining its cause, naming whether it is a gate, a check failure, stale entitlement or org policy.

The administrator asks the developer to confirm 2.1.178 or newer with `claude --version`, look for "/rc failed" in the footer, and copy the reason given in any "not yet enabled" error into the ticket.